The oncall.md file holds standing instructions for the Claude agent that responds to CI/CD failures at Anthropic. One instruction has Claude write a post-mortem to lessons.md, its incident log, and for the handoff SITREP (situation report). Sachin Malhotra's August 18, 2026 article also explains how Claude confirms that a fix worked as intended: it uses many of the same MCP Connectors and tools it relied on during the investigation.